`unzip`, `tar` and Node.js 22+ are requirements specific to the TypeScript SDK when it runs a worker for a self-hosted Claude Managed Agents sandbox, and the two utilities must be reachable on `PATH`. Workers written with the Python or Go SDK do not need those utilities, as they extract archives with their standard libraries. One dependency is shared by the SDK helpers in every language: bash has to exist at exactly `/bin/bash`, a location that is used directly without consulting `PATH`.